# Why a skill served over MCP is untrusted input

An Agent Skill is a directory of files, at minimum a `SKILL.md`, that gives an agent workflow instructions. The MCP Skills Extension (SEP-2640, created 2026-04-23, status Final) lets a Model Context Protocol server expose those files as resources, conventionally under `skill://` URIs. Because the text is written to instruct a model, it is a prompt-injection surface.

The basic rule is that the host, meaning the application that connects the model to servers, MUST handle MCP-served skill content as untrusted model input and apply the defenses it uses for any other server-provided text. Connecting a server does not make that server's skills authoritative. Skill resources MUST NOT outrank other context, and whether a skill gets loaded at all is a matter of explicit user policy.

That rule only works if the model can tell where the text came from, since the model, not the host, decides whether to follow a skill's instructions. Hosts therefore MUST tag the content with the identity of its originating server at the moment it enters model context, and MUST NOT make it look the same as a skill from the local filesystem.

The user needs similar visibility. A host SHOULD say which server supplied a skill when presenting it and SHOULD let the user inspect the content before it is loaded. It MAY also require approval per skill or per server before loading.

Skills call for more caution than tools do. A skill can put server-authored bytes on the host's filesystem and then tell the model to run them with host-side tools, which a remote tool call cannot do. Hosts MUST rank MCP-served skills as a higher-risk surface than remote tool invocation.

SEP-2640 is kept as a historical record of the accepted design; the current MCP specification holds the authoritative requirements.